**Q: Our top in-grid Claude model only clears the eval floor at higher effort, and by then it costs about what the tier we screened out would. Do we just accept that?**

Not yet. You have met both conditions of the extension trigger in the model × effort cost walk: the top row's low-effort cell failed, and that row's passing cells are priced near the above-grid extension tier. Probe the extension tier's low-effort cell before you stop. This is the only way to recover a tier that the cost-plausibility screen (the up-front cost projection deciding which tiers enter the grid) excluded by mistake. Project that cell effort-matched, multiplying the tier's token prices by a token profile measured at low effort, because a higher-effort profile overstates the cost by roughly the effort ratio.